`BedrockBackend.fromEnv()` builds a Bedrock backend from the environment in Anthropic's Java SDK, and it picks up a bearer token from the `AWS_BEARER_TOKEN_BEDROCK` variable. A bearer token authenticates with Amazon Bedrock in place of AWS credentials. The class is `com.anthropic.bedrock.backends.BedrockBackend`, and its result is passed to `AnthropicOkHttpClient.builder().backend(...)`, which is how the Java SDK is configured for Bedrock.

```java
import com.anthropic.bedrock.backends.BedrockBackend;
import com.anthropic.client.AnthropicClient;
import com.anthropic.client.okhttp.AnthropicOkHttpClient;

AnthropicClient client = AnthropicOkHttpClient.builder()
    .backend(BedrockBackend.fromEnv())
    .build();
```